Utility-pole inspectors dictate findings into a field app that streams back records in a JSON output format. In a valley, the connection dies halfway through a record. The app's generic handler resends the same follow-up request.

On message threads (Claude Platform beta, header `message-threads-2026-08-12`), resending the continue request is the normal remedy for a stream that drops before `message_stop`. It is not the remedy when the request uses a strict tool or a JSON output format. That drop is treated like output that doesn't match the schema: run none of the response's tool calls, and leave the thread uncontinued.

The app starts a new thread. It sends `system`, `tools`, and the full conversation from its own copy, without the broken response, so that the inspector's last message comes at the end. The request includes:

```json
"thread": {"type": "create"}
```